Marcus runs an evening study group for engineers who are new to building agents. Last week's exercise went nowhere because nobody could say what a good result looked like, so he wants one with a story, a deadline and a clear bar.

The Chief of Staff breakout exercise in Anthropic's agent-sdk-workshop repository supplies all three. Each participant plays chief of staff to a startup CEO whose board meeting is tomorrow. The agent they build has to pull the right information together and produce something the CEO can actually use with 90 seconds of reading, instead of 20 minutes of back-and-forth. Marcus can have everyone run `./workshop breakout chief-of-staff` from the repo root, press Enter for the default board meeting prep task, and then ask of each output whether a CEO could absorb it in a minute and a half.